`BetaManagedAgentsSkillParams` is the type in the Claude Managed Agents beta Agents API that specifies a skill to load in the session container. It is a union with two members: `BetaManagedAgentsAnthropicSkillParams` for an Anthropic skill and `BetaManagedAgentsCustomSkillParams` for a custom skill. A given value takes one form or the other.

```
BetaManagedAgentsSkillParams =
  BetaManagedAgentsAnthropicSkillParams or BetaManagedAgentsCustomSkillParams
```